**Why a classifier's comment, labels, or reviewers tool does nothing**

If a Claude Approvals classifier lists `comment`, `labels`, or `reviewers` under `tools` yet doesn't use them, and its new findings appear in the verdict comment rather than as review threads, check for observe mode. In that mode only `findings` and `code` remain available to the run. It takes effect when the policy file carries the setting below, or when all rules that name the classifier and match a changed file carry it. The feature is part of the Claude Approvals public beta for Team and Enterprise organizations.

```yaml
mode: observe
```